Priyanka is a product manager who has just been given access to Claude Code. She opens a session, stares at the empty input, and realizes she has no idea what to ask. The Claude Code prompt library was made for that moment. It is a page of copy-paste prompts tagged by task and role, meant for people who are unsure where to start or who want to try ways of working they haven't tried yet. One entry suits her directly:

```text
I am a PM. walk me through what happens when a user clicks Export to PDF, from the UI down to the result
```

The prompts are starting points rather than scripts, so she replaces details such as the button name with her own before sending. Selecting a prompt's title shows **Why this works**, which explains the pattern so she can write her own.